**One call to Get Project Usage didn't return all my projects. How do I get the rest?**

The response is paged. That holds for both Claude Enterprise Analytics API endpoints used to look up project names: Get Project Usage (IDs starting with `chan_`) and Get Chat Project Usage (IDs starting with `claude_proj_`). Read `next_page` from the response, repeat the same request with `page` set to that value, and stop once `next_page` comes back as `null`.

If you use the SDK or the `ant` CLI, either one can walk through the pages for you. When paging by hand, note that the stop signal for these endpoints is a `null` in `next_page`, whereas for the Usage and Cost Analytics API cost report you continue until `has_more` is `false`.